**Identity in layers: Kubernetes, Google and Anthropic on GKE**

A pod on Google Kubernetes Engine (GKE) runs under a Kubernetes service account. To call the Claude API through Workload Identity Federation (WIF), it needs a signed token from an issuer registered with Anthropic, and GKE offers two routes to one.

The first route adds a Google layer. With GKE Workload Identity enabled on the cluster, an annotation ties the Kubernetes account to a Google service account:

```yaml
apiVersion: v1
kind: ServiceAccount
metadata:
  name: inference-worker
  namespace: prod
  annotations:
    iam.gke.io/gcp-service-account: inference-worker@my-project.iam.gserviceaccount.com
```

Once the binding exists, the GKE metadata server produces a Google-signed token like the one a Cloud Run service or a Compute Engine instance receives. The issuer is `https://accounts.google.com`, the `email` claim is the same, and the token is fetched from the same URL. The Anthropic side is therefore configured just as for those platforms. A GKE token requested with `format=full` also includes `google.compute_engine.project_id`, `google.compute_engine.zone` and `google.compute_engine.instance_name`.

The second route leaves the Google layer out, because the binding is optional. The pod mounts a projected `serviceAccountToken` volume and uses the OpenID Connect (OIDC) issuer that belongs to the cluster:

```text
https://container.googleapis.com/v1/projects/PROJECT/locations/REGION/clusters/CLUSTER
```

That URL names a project, a region and a cluster, so the issuer is specific to one cluster, unlike `accounts.google.com`. Setup for this route follows the WIF with Kubernetes pattern.